To check a figure or a summary that your agent sent you, open the email, file, or spreadsheet it was drawn from. You don't have to hunt for that origin yourself, because Claude Duet (research preview) states it along with the number or summary. If Claude Duet reports a total taken from a spreadsheet, for example, it says which spreadsheet, and you can open it and confirm the figure.